Follow-through and root cause analysis are two of the eight best practices in the reconciliation skill of Anthropic's finance plugin. Follow-through means tracking open items to resolution, and the skill warns: "do not just carry items forward indefinitely". Root cause analysis applies to recurring reconciling items, the differences that keep reappearing in an account's reconciliation. For those, the underlying process issue should be investigated and fixed.